A food delivery company has a courier team and a payments team, each working in its own Slack channels. The platform engineer wants Claude to help each team with its own code, and wants that setup driven from the company's internal tooling.

A Claude Tag Bundle fits this goal. A Bundle can give Claude access to GitHub repositories wherever it is attached in Slack. The engineer can therefore put the courier repositories in one Bundle, put the payments repositories in another, and attach each one where that team works.

The Claude Tag API lets the internal tooling read a Bundle's repositories and replace them, which is how Claude gets to work with each team's code from Slack. This API is in beta, under the beta header `experimental-claude-tag-2026-10-21`, and only Claude Enterprise organizations can use it.